Thousands of users around the world, made up of developers, quant researchers and financial professionals, are claimed for one provider of market data that has a connector in the Claude marketplace. The figure comes from the marketplace listing itself and is no more precise than "thousands." The service described in these terms is Twelve Data.